A platform engineer has her issue-tracker bot starting agent runs, and now she needs a notice when each run finishes so the answer can be posted back. In the Linear × Claude Managed Agents bridge from anthropics/claude-quickstarts, that notice is an Anthropic webhook, an HTTP POST sent when a session changes state.

She registers it in Claude Console under Manage → Webhooks, where `<url>` is the bridge's public address:

- Endpoint: `<url>/managed-agents/webhook`
- Events: `session.status_idled` and `session.status_terminated`

The endpoint's secret, which begins `whsec_…`, goes into `ANTHROPIC_WEBHOOK_SIGNING_KEY`.

One condition decides whether any of it works: the endpoint must be in the same workspace as the Anthropic credentials that the bridge uses. Endpoints receive events only for sessions in their own workspace, so a mismatch produces zero deliveries, silently.